**Q: I jump between a dozen repos a week. I have my own style for commit messages, and I'd like Claude Code to know it everywhere. Do I need to copy something into each repo?**

No copying is needed. Make it a personal skill and store it in `~/.claude/skills`, under your home directory. A skill is a folder with a `SKILL.md` file of instructions that Claude Code applies when a request matches it, and the ones kept in that location follow you into every project you work on. Personal skills are the right home for individual preferences. Your commit message style is a typical case, and so are the format you use for documentation and the way you like code explained to you.